This `managed-settings.json` for Claude Code turns off users' hooks in Claude Desktop on 3P and keeps the hooks of one plugin:

```json
{
  "parentSettingsBehavior": "merge",
  "allowManagedHooksOnly": true,
  "extraKnownMarketplaces": {
    "acme-internal": {
      "source": { "source": "git", "url": "https://git.acme.example.com/claude-plugins.git" }
    }
  },
  "enabledPlugins": {
    "prompt-guard@acme-internal": true
  },
  "env": {
    "CLAUDE_CODE_SYNC_PLUGIN_INSTALL": "1"
  }
}
```

`acme-internal` stands for the `name` in the marketplace's `marketplace.json`, and `prompt-guard` for the plugin's name in that file; replace both. The plugin's files belong in the marketplace repository, under a relative `source` path. Hooks are actions that run at set points in a session.